**Where do the model and max tokens go in a batch?**

*I figured `Model` and `MaxTokens` would be set once on `BatchCreateParams` for the whole Claude message batch. I'm using the C# SDK. Is that how it's structured?*

Those settings go on each request instead. In the Anthropic C# SDK's Message Batches API, every entry in `BatchCreateParams.Requests` has two parts: a `CustomID`, which is a label that you choose, such as `"req-1"`, and a `Params` object that holds the message parameters. `Model`, `MaxTokens` and `Messages` all sit inside `Params`:

```csharp
new()
{
    CustomID = "req-1",
    Params = new()
    {
        Model = "claude-opus-5-6",
        MaxTokens = 1024,
        Messages = [new UserMessageParam { Content = "Hello" }],
    },
}
```

The `CustomID` comes back on the result item, so it tells you which request a result belongs to.